**Short version, please: what does it take to get Claude requests on Amazon Bedrock attributed to my end customers?**

You need user profiles, and the setup has three parts.

First, create the profiles in an organization on the Claude API. Creating them on Claude Platform on AWS is the alternative.

Second, link every AWS account that will send user profile IDs to Amazon Bedrock. Each account is linked to the organization that creates the profiles. Choose that organization carefully, since you can't unlink an account yourself.

Third, send the profile's ID in the request body, and only on requests that can carry it. Leave it out of Claude Opus 4.1 requests and batch inference jobs. Amazon Bedrock doesn't read the `anthropic-user-profile-id` header, so an ID sent only there attributes nothing.